A Console Admin API key is one of the credentials for the Admin API, Claude Platform's interface for managing an organization programmatically. The key begins with `sk-ant-admin...`. A request can carry it in either of two headers: `x-api-key` or `authorization: Bearer`. Provisioning is restricted, and only an organization member who holds the admin role can create such a key.